An infrastructure engineer at a freight company already keeps his team's encryption keys in a cloud provider's key service. He wonders whether a key held there can also encrypt the data that his organization stores on the Claude Platform, and which providers would work.

Customer-managed encryption keys (CMEK) on the Claude Platform are built for this arrangement. An organization can encrypt certain data at rest, meaning stored data, with a key that it owns in its cloud key management service (KMS). Anthropic names two services for this: AWS KMS and Google Cloud KMS. If the engineer's keys live in either one, he can supply a key from there, provided his organization is eligible and has been given access by its Anthropic account team. The encryption applies to certain data at rest, which is narrower than all of the organization's data.